Key rotation affects manual verification of ID tokens in the Sign in with Claude beta. Since the signing keys rotate, the set an app fetched may hold no key matching a token header's `kid` (key) and `alg` (algorithm). In that case, fetch the keys again from the discovery document's `jwks_uri`. If a match is still missing, reject the ID token.